Caching first, then a joint sweep of model, effort and thinking, then one measurement of each remaining change, then sets of changes switched on together and tried on the best settings from the sweep: that order lets a Claude API workload be tested for latency without crossing every lever with every other, which is unaffordable on any real eval. The sequence is applied per workload, and it forms the testing stages of the measured search.